**I've managed Meta accounts for years and I'm wary of tools that touch targeting. Am I right that the audience skill in Facebook Ads Optimizer - Automations.app only analyzes, and won't suggest sensitive targeting?**

Yes, that matches how the plugin's Claude marketplace listing describes it. The skill is called `facebook-ads-audience-placements`, and it analyzes three things: the audiences of Meta ad sets, Advantage+ controls, and placement breakdowns. Two limits are stated for it. It does this work without proposing sensitive targeting, and it does not change campaigns. Its role is analysis of the ad-set audiences, controls and placements, and the campaigns stay as they are.